**Any setting worth changing before asking Claude for a big app with lots of parts?**

Yes. Open Claude's model menu and raise the effort level, or turn on thinking if the model you're using has that toggle. Either choice lets Claude plan the architecture before it starts building. This step is optional, and it is meant for complex apps made of multiple components. An anatomy explorer with a full-body view, a brain view, tabs that filter by body system, information panels and sound feedback is the sort of build where that planning is useful. The thinking toggle depends on the model, so check whether yours offers it.